**Q: I ran into `BetaManagedAgentsStartEventPreview` while reading about Managed Agents sessions. What can a value of that type be?**

It can be one of two things. In the Claude Managed Agents beta Sessions API, `BetaManagedAgentsStartEventPreview` is a union type, meaning that any value of it is one of a set of other types. The two members are `BetaManagedAgentsAgentMessagePreview` and `BetaManagedAgentsAgentThinkingPreview`.

The definition reads:

```
BetaManagedAgentsStartEventPreview = BetaManagedAgentsAgentMessagePreview or BetaManagedAgentsAgentThinkingPreview
```

Code that receives a start event preview therefore needs to handle both the agent message preview and the agent thinking preview.